To have Claude write test cases for a prompt that produces Python, JSON or Regex for AWS tasks, the request covers four points. It explains what the dataset will evaluate, gives an example array of `{"task": "Description of task"}` objects, restricts the scope of each task, and says how many objects to return. The scope and count are worded this way:

```text
* Focus on tasks that can be solved by writing a single Python function, a single JSON object, or a single regex
* Focus on tasks that do not require writing much code

Please generate 3 objects.
```

These lines close the prompt inside the Python function `generate_dataset()` in Claude Academy's "Claude with Google Cloud's Vertex AI" course.